**Checklist for converting a regular Claude Messages call to beta in C#?**

*I've shipped plenty of non-beta code with the Anthropic C# SDK and only want the diff.*

Three things change and one is added, while the overall shape of the request stays the same.

| | Non-beta | Beta |
|---|---|---|
| Client path | `client.Messages.Create` | `client.Beta.Messages.Create` |
| Namespace | `Anthropic.Models.Messages` | `Anthropic.Models.Beta.Messages` |
| User message type | `UserMessageParam` | `BetaUserMessageParam` |
| Extra property | none | `Betas = ["<beta-flag>"]` |

The beta column applies to any feature behind an `anthropic-beta` header, and `<beta-flag>` stands for that feature's flag. One name does not change: both namespaces define a `MessageCreateParams`. Use the one from the namespace that matches the client path you call.